`@claude review stop` doesn't halt push reviews in a repository where Code Review, Claude's managed GitHub review service, is set to **After every push**. Pushes keep starting reviews there after the comment is posted. To stop those reviews on one pull request, convert it to a draft, which automatic reviews skip. Marking the pull request ready for review again starts a review.